One to two years counts as short-term and three to five years as medium-term when an equity research initiation report sorts a company's growth drivers. Every major driver then receives the same treatment: Current State gives baseline metrics, Opportunity gives market size and growth potential, Timeline & Milestones gives expected progress, and Risks & Challenges says what could prevent it. This framework is Growth Outlook, pages 20-22 of the initiating-coverage report template in Anthropic's anthropics/financial-services repository.